**Q: I'm new to Anthropic's single-agent-loop skill. How does Claude know when it has actually finished a step?**

Each step of the single-agent-loop skill, which moves a system of subagents toward one agent loop, has a stated finish line. The audit is done when the person has seen the inventory and agreed the verdicts. The baseline is done when the current system has a score the person trusts. The three repeating steps each end in a comparison: merge is done when one pair is merged and compared, fold when one subagent is folded and compared, and keep-as-a-tool when one kept subagent is called as a tool and compared. Upkeep, the last step, is done when the prompt, skills and ownership rules are tidy. The skill ships in the anthropics/single-agent-loop-kit repository on GitHub.